**`ant.sh` and `anthropics/tap/ant`**

`ant.sh` is the install script for the `ant` CLI, the command-line tool for the Claude API. It is fetched with `curl` and piped to `sh`, and this works on macOS, Linux and Windows Subsystem for Linux (WSL):

```bash
curl -fsSL https://platform.claude.com/install/ant.sh | sh
```

`anthropics/tap/ant` is the name to give Homebrew for the same CLI. This second route is for macOS:

```bash
brew install anthropics/tap/ant
```